**Tree read or screenshot: which should come first, and when is the picture actually worth it?**

Start with the tree. In the Claude API's browser use tool (`browser_toolset_20260801`), `read_page` returns the page's accessibility tree. On a typical page it often uses fewer input tokens than a screenshot, and it gives Claude element references like `ref_4` that can be acted on immediately. For a large page, the read can be scoped to a container by passing its `ref`, or filtered:

```json
{ "filter": "interactive" }
```

A `screenshot` is still the right observation when the task depends on images, visual layout, or rendering state.